`version` in the body of an agent update (`POST /v1/agents/{id}`) lets a Claude Managed Agents caller choose between two modes, and the field is not required. Including it turns on optimistic concurrency: the update is refused with a 409 unless the value matches the agent's current version. Leaving it out means no such check runs and the change goes through unconditionally.

With the check:

```json
{"version": 3, "description": "Triage agent"}
```

Without it:

```json
{"description": "Triage agent"}
```